Anthropic's Shopify case study reported two outcomes from Sidekick, the AI-enabled commerce assistant that Shopify built using Claude on Google Cloud. Complex data analysis that once required technical training happened through natural conversation. New entrepreneurs, the case study said, could achieve their first sales in days rather than weeks.